Tool call blocks in a Claude API response are not enough to justify running tools. A hand-written streaming loop in Python adds one last gate before execution, so that any stop reason it has no handler for produces an exception naming that reason. Execution proceeds only when `response.stop_reason` equals `"tool_use"`.

```python
tool_uses = [b for b in response.content if b.type == "tool_use"]
...  # handle the expected stop reasons and the empty list
if response.stop_reason != "tool_use":
    raise RuntimeError(f"stopped early: {response.stop_reason}")
for block in tool_uses:
    ...  # validate, then run
```